**Claude for Outlook: list of data deleted at sign-out or account switch**

Claude for Outlook data that the Claude for M365 add-in deletes from device storage at a sign-out or an account switch consists of four groups:

- Saved Outlook conversations and their attachments.
- The writing style guide, scratchpad, saved edits to drafts, and draft preferences in `claude-mail-style`.
- The text in the Writing style field, and the text that Claude added to the Outlook Instructions field.
- Everything in `claude-office-snipped-results` except the time of that deletion.

None of it can be recovered afterwards.